**Q: My impression is that the OKX plugin for Claude is purely numbers from the exchange, with nothing on headlines or social chatter. Have I got that right?**

Not quite. The connector in OKX-Global-ATK-Simple, a Claude marketplace plugin for the OKX crypto exchange, goes beyond prices and order books. It can scan news and posts on X, and it does so with sentiment scoring. It can also view the macro economic calendar. News even appears in the plugin's one-line summary, "Crypto markets, smart money, news and portfolio data." You could ask Claude to check sentiment-scored news and X posts and then pull up the macro calendar, all through the same read-only connector.